An engineering manager at a logistics software company asks forty developers each Friday how much they used Claude Code, then pastes the answers into a spreadsheet. Half the replies never arrive, and the ones that do are guesses.

The Claude Code Analytics API, also called the Claude Code Analytics Admin API, replaces that survey. It gives programmatic access to usage and productivity metrics for an organization's Claude Code users, aggregated per day, so the manager can study developer productivity and build a custom dashboard on measured numbers. The endpoint lives on the Claude API:

```text
https://api.anthropic.com/v1/organizations/usage_report/claude_code
```

A scheduled script can call that URL with Admin API credentials and a `starting_at` date, store each day's records, and feed them to whatever charting tool the company already runs.